**Notes for automating key attachment with the Admin API**

An engineer who provisions Claude Platform workspaces from a pipeline may want encryption keys handled there too. The feature is customer-managed encryption keys (CMEK): Anthropic encrypts certain data at rest with a key that the customer keeps in its own cloud key service. On Claude Platform, the Admin API can add such a key and attach it, so the step can be scripted. Four properties of CMEK should shape that script.

**Attachment runs one way.** Provisioning pipelines usually assume that a failed run can be rolled back. After a key is attached, though, it can't be removed and no other key can take its place. Leave out any "detach on failure" or "swap key" stage, and put a human approval in front of the attach step.

**The role is specific.** Setting up CMEK on Claude Platform takes the Organization Admin role. Settle which person with that role owns the setup before writing the pipeline.

**Retention is tied to the key.** A workspace that has a key must retain data. Have the approver acknowledge that condition for each target workspace.

**The effect can reach past the target.** Attaching a key can turn on Access Transparency, a separate feature, and its scope is either the one workspace or the whole organization. A job that looks local to a single workspace may thus change something for everyone. State this in the approval prompt.

The key itself lives outside Anthropic. Claude Platform accepts one from Azure Key Vault, Google Cloud KMS, or AWS KMS, so the pipeline's input should record which service holds it.